Playtest write-ups at a board game publisher feel forced. The developer demanded exactly three findings in every summary, so a session that exposed one big rules problem gets the same shape as a session with a dozen small ones.

When adaptation is useful, the template in an Agent Skill should be flexible guidance. A Skill on Claude Platform is a set of instructions in `SKILL.md` that Claude loads when the task calls for it. The flexible form presents a default, uses open placeholders, and grants permission to change sections:

````markdown
Here is a sensible default format, but use your best judgment based on the analysis:

```markdown
# [Analysis Title]

## Executive summary
[Overview]

## Key findings
[Adapt sections based on what you discover]

## Recommendations
[Tailor to the specific context]
```

Adjust sections as needed for the specific analysis type.
````

Exact-structure wording remains the right tool for strict requirements such as API responses or data formats.